An open-source maintainer has spent an afternoon testing the daily-brief agent, a Claude Managed Agents quickstart that posts a morning summary of Slack and GitHub activity. She wants to try it on demand, adjust her settings, clear out what her test runs recorded, and later remove the whole thing.

Each job has a script in the quickstart's `scripts/` folder:

```bash
scripts/run.sh
scripts/seed-preferences.sh preferences.md
scripts/reset-state.sh
scripts/teardown.sh
```

`run.sh` starts a run now, shows what happened and prints the run's cost. `seed-preferences.sh` writes `preferences.md` into the preferences store, which the agent reads on every run. `reset-state.sh` empties the state store, where the agent keeps its own records, so the first real run starts clean after testing. When she is done with the quickstart, `teardown.sh` removes all six resources that setup created.